2,000 characters is the cap on the live progress checklist that Claude posts in Slack through Claude Tag, and in busy threads it is reposted no more often than every 15 minutes; both limits came with Claude Code 2.1.274. From that release, owners filling in the Add channel or Add workspace form in Claude Tag admin settings can choose among Inherit, Allow, Channel only and Restrict at the outset, through a setting called Guests.